**Someone mentioned Start, Build and Scale. How much spending does each one allow on the Claude API?**

Those three are usage tiers, and each carries a monthly spend cap, meaning the maximum an organization can spend on the Claude API within one calendar month:

| Usage tier | Monthly spend cap |
| --- | --- |
| Start | $500 USD |
| Build | $1,000 USD |
| Scale | $200,000 USD |

As an illustration, a workload costing $3,000 a month would exceed both the Start and Build caps and fit only under Scale among these three. Reaching the cap pauses API usage until the next month begins, unless you request a higher limit sooner. Your own organization's cap appears under Spend limits in the Claude Console, at `platform.claude.com/spending/spend-limits`.